Compaction, summarization and sub-agent calls are forks when they run as separate Claude API requests. A fork can read the parent's prompt cache only by reproducing the parent's exact prefix. The procedure is to copy `system`, `tools` and `model` from the parent request verbatim and then append the fork's own content at the end. If the fork rebuilds any of those three with a difference of any kind, it misses the parent's cache entirely.